**A colleague told me the blurb for "The expanding toolkit" at Code w/ Claude 2026 argues that things we used to build heavy scaffolding for now live in the model. Did I hear that right, and which things?**

Yes, that is the claim in the description of "The expanding toolkit," a Code w/ Claude 2026 session. It says that over the preceding year, capabilities that used to require heavy scaffolding moved into the model. Four are named: reliable tool use, context management, writing and running code, and computer use. The list closes with "and more," so those four are examples, not the full set. The session itself walks through these capabilities, shows what changed between model generations, and demonstrates how they compose into agents that finish work.